**`--raw-output` and unquoted strings**

`--raw-output`, short form `-r`, makes Anthropic's `ant` CLI print a string result without its surrounding quotes, following jq's convention. It is meant to be paired with `--transform`, which selects a field from the Claude API response by GJSON path. Together they produce a bare scalar that a shell can store:

```sh
AGENT_ID=$(ant beta:agents create --name "My Agent" --model '{id: claude-sonnet-5-6}' \
  --transform id -r)
```

Here the beta create command returns the new agent, `--transform id` picks its ID, and `-r` drops the quotes.